**Noticing a Bash command that was backgrounded on timeout**

A Bash command that hits its timeout can be moved to the background automatically, and an application built on the Claude Agent SDK for TypeScript may need to notice when that happened. Release 0.3.210 added a signal to the tool's output for this case. On `BashToolOutput`, the field set for such auto-backgrounded commands is `timedOutAfterMs`.